Having cut refusal-retry costs in a chat feature, an engineer at a farm-irrigation company tries to reuse the trick in a second product, a season-planning agent built on Managed Agents. She looks for a place to pass the retry token and finds none.

The trick is fallback credit, and it exists only on the Messages API. There, with the `fallback-credit-2026-07-01` beta on both requests, a refusal returns `fallback_credit_token` in `stop_details`, and a retry on a permitted fallback model sends it back so the conversation isn't billed twice for caching.

An application on Managed Agents can't redeem such a token. The planning agent has to deal with the refused turn another way, following Claude Platform's Refusals and fallback guidance. The chat feature, which calls the Messages API, can keep using fallback credit unchanged.